The `/v1/sessions` path in Claude Managed Agents (beta) serves two read operations over raw HTTP. A `GET` on the bare path lists sessions. A `GET` with a session ID appended retrieves that session's details. Both requests send the four common Managed Agents headers: `Content-Type: application/json`, `x-api-key`, `anthropic-version: 2026-10-21` and `anthropic-beta: managed-agents-2026-04-01`.

```bash
HEADERS=(
  -H "Content-Type: application/json"
  -H "x-api-key: $ANTHROPIC_API_KEY"
  -H "anthropic-version: 2026-10-21"
  -H "anthropic-beta: managed-agents-2026-04-01"
)

# List sessions
curl https://api.anthropic.com/v1/sessions "${HEADERS[@]}"

# One session's details
curl https://api.anthropic.com/v1/sessions/$SESSION_ID "${HEADERS[@]}"
```